An engineer who already uses Claude Code well and wants teammates to follow may need a plan for the first month, answers to the concerns colleagues raise, and something short to pass around. Those needs are met by a thirty-day playbook, advice on common concerns, and a hand-out reference sheet, which come together with a description of how a team champion behaves. None of it must be completed in full, since it is a collection of patterns that have worked across many engineering organizations. Anthropic publishes it in the Claude Help Center as the Claude Code champion kit.